**Can I just delete a Claude Message Batch that's still running?**

*I submitted the wrong prompts in a batch on the Claude API. I figured I'd send a DELETE right away and that would stop it and wipe it in one go. That works, right?*

It doesn't work that way. Deleting is not a shortcut for stopping a batch. The Claude API allows a Message Batch to be deleted only after its processing has finished, so a batch that is still in progress is not eligible yet.

For your mistaken batch, do two things in order. First, cancel it. Then, when it is no longer processing, remove it with `DELETE /v1/messages/batches/{message_batch_id}`. Cancelling is the required first step for any in-progress batch that you want to delete.